Every time Claude edits her front-end code, Ana runs the compiler by hand and pastes the errors back into Claude Code. Her project has both TypeScript and plain JavaScript files, and she would like to stop relaying messages.

The code intelligence plugin `typescript-lsp` fits, and it covers both TypeScript and JavaScript. A code intelligence plugin connects Claude Code to a language server so that Claude sees diagnostics for its own edits. This one needs the `typescript-language-server` binary, which Ana installs first with npm:

```
npm install -g typescript-language-server typescript
```

She then runs `claude` in a terminal and installs the plugin at its prompt:

```
/plugin install typescript-lsp@claude-plugins-official
```

The binary has to be on the `PATH` of the shell she starts `claude` from. Cloud sessions don't start plugin language servers, so this setup applies to her terminal sessions.